A sales manager remembers that a client raised a pricing concern on a call some weeks ago, but she cannot recall the exact words, and she would like to ask Claude about it. Her team's calls are kept in Otter.ai's meeting intelligence platform.

The Claude marketplace has a listing for this, named Otter.ai, with the tagline "Unlock your meeting intelligence". What it offers is Otter's MCP Server, the piece that integrates with Otter.ai's meeting intelligence platform. Through that integration, users can do three things: search meeting transcripts, retrieve conversation records and extract insights.

Those abilities match the manager's problem. She can search the transcripts for the pricing discussion, retrieve the record of that conversation, and extract insights from what was said. To set it up, she opens the Otter.ai listing in the Claude marketplace and selects "Add to Claude".